The `supplier-quote-request` skill in Claude for Manufacturing lists four ways restricted data shows up. One is an ITAR or EAR marking in the drawing title block or border. Another is a distribution statement, or the words "export controlled", in a document header. A third is a customer program known to be defence, space or controlled, captured in `## Plant context` during `onboarding`, the plugin's setup skill. The last is a supplier who is not on the plant's cleared list for that program.